Oliver, a bookkeeper, can't remember whether his Claude account is linked in his firm's Slack. He was about to message the office admin and ask her to look it up.

He can check this himself without leaving Slack. The Claude app in Slack has a **Home** tab that shows connection details. Oliver selects **Claude** in his Slack sidebar, opens the **Home** tab, and reads his connection status there. The same tab has a **Disconnect** option for his Claude account; using it removes the account connection and deletes past conversations within 30 days.

The Slack connector, which lets Claude in claude.ai search Slack on Team and Enterprise plans, is managed in a different place: **Customize > Connectors** in claude.ai.